The Kpler MCP connector, the Claude marketplace plugin for read-only access to Kpler's maritime and commodities intelligence, offers congestion, fleet and freight tools. They include `kpler_get_congestion_series`, `kpler_get_congestion_vessels`, `kpler_get_fleet_development_series`, `kpler_get_fleet_development_vessels`, `kpler_get_fleet_utilization_series`, `kpler_get_fleet_utilization_vessels`, `kpler_get_freight_fixtures`, and `kpler_get_freight_metrics_series_alt`. Claude can read through these tools but cannot use them to modify data in Kpler's systems.